Complex, high-stakes processes that drive business outcomes are the eventual target for a startup's AI agents, and shared systems spanning several functions are the route to them. A startup can move in that direction only after agents are already doing real work and have earned the team's trust. Anthropic lays out this progression, under the heading "Scaling from initial wins", in its article "Building AI agents for startups".